An events technician wants walk-in music to play in a Zoom meeting before a webinar host arrives. His Windows program joins and feeds a WAV file in as its microphone, but attendees hear nothing at all.

For the Zoom Meeting SDK for Windows, the send-raw-data guide in the Zoom plugin (anthropics/knowledge-work-plugins repository) ties silent audio from a virtual microphone to a wrong chunk size. A chunk is the piece of audio data sent at one time, and the guide's fix is to send the audio in 640-byte chunks.

So the technician splits his audio data into pieces of 640 bytes. The guide also says to skip the WAV file's 44-byte RIFF header, since the signed 16-bit PCM samples come after it. It treats silence separately from glitchy sound, which it blames on a wrong sample rate and fixes with 48000 Hz.